# Questions from first-time authors of Claude Code mods

**What is the least I have to create?**
A mod is a plugin directory with three required files. They are the manifest at `.claude-plugin/plugin.json`, the file `hooks/hooks.json`, and a hooks module such as `hooks/register.js` that acts as the entry point.

**Does the manifest need extra fields because the plugin is a mod?**
No. Mods add no required fields to the plugin manifest.

**Are tests mandatory?**
They are optional. If you want them, end the file names in `.test.ts` or `.test.tsx` and run them with this command:

```
claude plugin test
```

**How do I find the fields of an event such as `tool.call`?**
Open the mod type declarations, `claude-code.d.ts`, and search for the name with its quotes: `'tool.call'`. The entry you land on names a type, and that type lists the fields.

**Where is the `next` argument of a hook described?**
Search the same declarations for `type Next<`.

**I know a method is called `$.fs.write`. What do I search for?**
Look for its namespace followed by a colon and a brace, which here is `fs: {`. The methods of that namespace come right after it.

**What about props?**
There are two patterns. For a render site, type the site's name with a colon, as in `AbovePrompt:`. For an element, append `Props` to its name, as in `ButtonProps`.

**Which version of the declarations applies to me?**
The GitHub copy in `anthropics/claude-code` can describe a different Claude Code version from the one you have installed. Search the copy that Claude Code writes into your mod's directory to match your version.